**Mixing approaches when one doesn't help**

A high school debate coach tried one tip for settling in with a newer Claude model: he let it look through his earlier chats. He had very few of them, noticed little difference, and concluded that nothing would ease the switch.

Anthropic offers several strategies for adapting to a Claude model transition. They include testing newer models early with side-by-side comparisons, enabling memory and past-chat search, and using projects with custom instructions and custom context. Not all of them apply in every circumstance. In most cases, though, Anthropic expects some combination to help smooth the transition, and it encourages users to experiment with these and other strategies to find what works best for them.

The coach's next step could be a project holding instructions about how he wants arguments critiqued, with memory enabled alongside it.